**0.09%, 5.83% and 19.03%: three prompt injection success rates**

Three attack success rates allow a comparison across permission modes. The highest, 19.03%, belongs to GPT-5.6 Sol in Codex Full Access mode, and 5.83% belongs to the same model in Codex Auto-review mode. The lowest, a 0.09% average, is for Anthropic's latest models at the time in Claude Code's `bypassPermissions` mode with no additional safeguards. Task type mattered too: text tool results and screenshot-based browser work gave different rates, with browser tasks higher for OpenAI models. Anthropic published the figures in August 2026 from an evaluation it commissioned from Trajectory Labs.